**Say someone overwrites a stored `plan.docx` by uploading `draft-v2.docx`. Which name does my Inference hooks server see?**

It sees `plan.docx`. When an upload replaces a stored file, the file frame (the request Anthropic sends your AI security server under file checks, in beta) sets `file_name` to the stored file's name. The rest of the `file` object describes the new file: `media_type`, `size_bytes`, `sensitivity_labels` and `content`.

Nothing in the frame tells a replacement from a new upload, so a rule such as "deny overwrites, allow new files" has no field to match on. Inference hooks are available only to Claude Enterprise organizations, and file frames go only to those with **Check files** on.